# Version reference: three changes to Claude Code's `import` and `remote-control` commands

The same command line can behave differently across Claude Code releases. These three version boundaries matter when you read old logs or reuse old scripts.

| Version | Command | Change |
| :- | :- | :- |
| v2.1.222 | `claude import` | Message replaces an interactive session |
| v2.1.248 | `claude remote-control` | Own flags no longer fail after a leading global flag |
| v2.1.300 | `claude remote-control` | Two sandbox flags removed |

**v2.1.222.** `claude import` brings configuration into Claude Code through an import flow that can be turned off. Before this version, a build with the flow off took `import` to be a prompt and started an interactive session. The message `` `claude import` is not yet available in this build `` was not printed.

**v2.1.248.** `claude remote-control` starts the Remote Control server. In earlier versions, putting a global `claude` flag ahead of the verb meant the command didn't accept its own flags, and it failed with an `unknown option` error. This shape was affected:

```bash
claude --verbose remote-control --spawn=worktree
```

**v2.1.300.** The flags `--sandbox` and `--no-sandbox` were removed from `claude remote-control`, where they had no effect. With either flag after `remote-control`, the server exits with code 1 instead of starting:

```text
Error: --no-sandbox is not supported by claude remote-control. The flag had no effect and was removed. Remove it from the command.
```

A script or service definition written for an earlier version may still carry one of them. Delete the flag there too, then run the command again.